# Trusting human feedback in a self-improving agent

In the pattern that Warp built on the Claude Platform, human comments on an agent's output become edits to a skill, the file that holds the agent's domain instructions. An improver agent reads the comments and proposes the edits, so the question of whose comments to believe is central to the design.

The Warp team's starting assumption is that feedback will sometimes be wrong, and that an agent should not accept it blindly. The team recommends supplying the agent with context for sanity-checking what it is told and filtering whose input counts. It also recommends keeping a human involved, either where feedback is filtered or at final review.

The team gives related advice for domains that aren't verifiable. Wherever golden outputs exist, deterministic evals against them should carry the weight. Where human feedback has to be used, it should come only from domain experts, and the floodgates should stay closed.

Warp's issue triage agent shows detailed feedback at work. After the agent missed a label on a GitHub issue, a Warp maintainer explained on the issue what he expected and why. The scheduled "update triage" improver agent identified the concrete signals in the maintainer comments and proposed the smallest edit that captured them. Its PR changed the inner triage skill so that the "ready to spec" label is applied when an issue describes a real problem, even though the exact UI or UX shape remains undefined. In Warp's loop, such a PR reaches the next triage run only after a human reviews, approves and merges it, which places the human check at final review.